A market research firm's agents produced several reports this morning on a freshly upgraded self-hosted Claude Managed Agents deployment. The team now plans to roll back by restoring last night's database backup, and an analyst asks whether the reports will survive.

They won't survive without action. A restore discards everything that clients have written since the backup started, and two kinds of files need attention beforehand:

* **Workspace files.** Sessions created since the backup lose their `/workspace` files unless the team copies them.
* **Files API outputs.** Outputs written after the backup are lost, so the team downloads the ones it needs while the new release is still running.

For the firm, this sets the order of work. The analyst lists the reports that matter, an engineer downloads those Files API outputs before shutting down the upgraded release, and the `/workspace` files of this morning's sessions get copied.